**Flag confidence, surface conflicts, attribute claims**

A reader of an enterprise search answer should be able to tell shaky information from solid facts and see where results contradict one another. Claude is therefore told to mark confidence levels where appropriate, state conflicts openly, and tie every claim to where it came from. Giving uncertain material the same assurance as well-supported facts, or leaving a contradiction unflagged, counts as an anti-pattern. This guidance is part of knowledge-synthesis, a skill in Anthropic's enterprise-search plugin on GitHub (knowledge-work-plugins repository).